**Everyone except excluded roles** is the value **Inspect** takes when you first turn on **Limit by role**, the switch controlling the **Who is inspected** section of Claude Enterprise Inference hooks. The exclusion list begins empty, so your AI security server inspects every governed request unless **Inspect** is changed to **Only selected roles**. Switching **Limit by role** off again, then confirming, deletes all excluded roles and turns **Only selected roles** off, which restores inspection of everyone.